**I already have a compact edit in `context_management`. I figured I could add manual compaction on top, but `compactBeforeNextTurn()` throws. Why?**

The Anthropic TypeScript SDK's tool runner doesn't let you combine the two. `runner.compactBeforeNextTurn()`, which schedules a summary of the conversation under the `compact-2026-09-04` beta, throws if the runner's `context_management` param contains a `compact_*` edit.

Reversing the order doesn't get around it. If a compaction is already scheduled and you then add a `compact_*` edit with `setMessagesParams()`, that call throws as well. To use `compactBeforeNextTurn()`, remove the `compact_*` edit from `context_management`. Without such an edit, the runner leaves `context_management` out of the compaction request and sends it again afterwards.